Customer-managed encryption keys reach organization webhook endpoints (Claude API, beta) through the default workspace. Anthropic keeps the organization's endpoints in that workspace, so its key setting decides whether your key is involved. When the default workspace uses a customer-managed encryption key, Anthropic encrypts each endpoint's `name`, `description`, and signing secret with it, on the requests that encrypt those values. Other fields, `url` among them, are not encrypted with your key.